**The code execution environment and script token cost**

The code execution environment that hosts Agent Skills supplies filesystem access, bash commands and code execution. With these, Claude can launch a utility script, a pre-made program shipped in the Skill, without loading its full contents into context:

```bash
python scripts/analyze_form.py input.pdf > fields.json
```

For a script run through bash this way, the output is the only part that consumes tokens.